**Giving everyone in a company the same Claude plugin**

A company that wants its members to have a Claude plugin, such as an `expense-reports` plugin carrying its approval rules, can distribute it through its organization. The plugin may be installed by default for members, or it may simply be made available to them. This route exists on Team and Enterprise plans, and the person who makes either choice is an organization Owner. A marketplace of your own and Anthropic's directory are the other two ways to distribute a plugin.